**We're moving a chat assistant to Claude Fable 5.1. Should our 1-hour cache setting come along unchanged?**

*Users typically pause 10 to 15 minutes between messages.*

Probably not. On Claude Fable 5.1, Claude Fable 5.2 and their Mythos counterparts, prompt cache reads cost 0.025x base input price, which changes the math for 5-60 minute gaps. Instead of paying the 2x write for the 1-hour TTL (time-to-live), stay on the default 5-minute TTL and send keep-alives: re-send the previous request with `max_tokens: 0` shortly before the entry would expire. Each one bills just a cheap cache read.

This usually beats the 1-hour TTL unless pauses regularly approach an hour, which yours don't. Send keep-alives with `stream` off. Requests using structured outputs (`output_config.format`) or Message Batches can't take this form and should keep the 1-hour TTL.